Claude Opus 5.6, the current Opus model, matches the legacy Claude Opus 5.5 on five specifications: a 1M-token context window, 128K max output on the synchronous Messages API, $4 input and $20 output per million tokens, always-on adaptive thinking, and `medium` default effort on the Claude API. The two differ in reliable knowledge cutoff, which is October 2026 for Claude Opus 5.6 and June 2026 for Claude Opus 5.5.